**Tool schemas go out with every request. Cacheable? Where does the flag go?**

Yes. In a Claude Messages API request, add `"cache_control": {"type": "ephemeral"}` to the final entry of the `tools` array. That tool and every tool defined ahead of it are cached together as a single prefix, so one marker is enough:

```json
"tools": [
  {
    "name": "get_weather",
    "description": "Get the current weather in a given location",
    "input_schema": {
      "type": "object",
      "properties": { "location": { "type": "string" } },
      "required": ["location"]
    }
  },
  {
    "name": "get_time",
    "description": "Get the current time in a given time zone",
    "input_schema": {
      "type": "object",
      "properties": { "timezone": { "type": "string" } },
      "required": ["timezone"]
    },
    "cache_control": { "type": "ephemeral" }
  }
]
```

Here `get_weather` has no marker of its own but is cached along with `get_time`. The field sits beside `name`, `description` and `input_schema`.